**Q: My Zoom Windows Meeting SDK bot compiles, but none of my callbacks ever run. A colleague thinks I'm missing a Windows message loop. Is that likely?**

Your colleague is very probably right. According to the zoom-meeting-sdk-windows skill in the partner-built Zoom plugin (Anthropic's knowledge-work-plugins repository), 99% of "callbacks not firing" issues are caused by a missing Windows message loop, and the skill labels it the most common issue. The SDK requires a `PeekMessage()` loop.

The skill's guide at `troubleshooting/windows-message-loop.md` explains why the SDK needs that loop, how to implement it correctly, and how to diagnose callback issues. It is also the first document the skill lists for runtime errors.